The business-pulse skill in Anthropic's small-business plugin lists things Claude must not do when building its one-page snapshot. Once invoked, it should not ask permission before pulling data; a question like "should I check QuickBooks?" defeats the point. It should not invent or estimate numbers, and a data source that returned nothing is marked "n/a" explicitly. Connector errors should not appear in the middle of the pulse either. They are logged to the appendix so the pulse leads with what was delivered.